**Running a session with a different model, system value, or skills**

A session in Claude Managed Agents may need another model, a different `system` field, or a different set of skills than its agent defines. An update to the existing session cannot deliver that, since post-creation changes are limited to `tools` and `mcp_servers`. The choice has to be made at session creation, by passing `model`, `system`, or `skills` as agent configuration overrides. Managed Agents is in beta (header `managed-agents-2026-04-01`).